**Free-text search in the Small Business plugin's CRM field mapping**

Free-text search, as mapped in `crm-of-record.md` of Anthropic's Small Business plugin, uses `search_crm_objects` in HubSpot. In Zoho CRM it uses `searchRecords`, or `executeCOQLQuery` for anything selective. Salesforce takes three steps with Headless 360's tools: the skill runs `discover` for "search records", calls `describe` on the operation it finds, then runs it with `dispatch_readonly`. For anything selective in Salesforce, the skill uses a SOQL query through the query operation, following the same three steps.